**The `tools` parameter of `client.messages.create`**

The `tools` parameter hands Claude the list of tool definitions in a Messages API call. In the Claude Cookbook customer service agent recipe (April 3, 2024, Python), it appears in every call: the first one with the user's question and each follow-up that carries a tool result. `MODEL_NAME` is `"claude-opus-5-5"`, `client` is `anthropic.Client()`, and `messages` is the conversation.

```python
response = client.messages.create(
    model=MODEL_NAME, max_tokens=4096, tools=tools, messages=messages
)
```